Minutes before a client call, an account executive searches for pricing discussions, and her email tool happens to return an error while chat and cloud storage respond. Under the search skill of Anthropic's enterprise-search plugin, one failure does not block the other sources. Claude is told to present the results from the sources that worked and to add a note about the ones that failed:

```
[Results from successful sources]

Note: I couldn't reach [failed source(s)] during this search.
Results above are from [successful sources] only.
```

In her case the note would name email as unreachable and say that the results come from chat and cloud storage only. She gets what was found and knows which tool was left out of the answer.